**Can I read the hash off every listed entry?**

*Building a path-to-hash map of a Claude Managed Agents memory store in Python. Safe to assume each item from `list` has `content_sha256`?*

No, check `type` first. The listing returns `Memory | MemoryPrefix` entries. A `"memory"` entry exposes metadata such as `path`, `content_size_bytes` and `content_sha256`. A `"memory_prefix"` entry is a directory-like node in a hierarchical listing, and it has just a `path`.

```python
hashes = {}
for m in client.beta.memory_stores.memories.list(store.id, path_prefix="/"):
    if m.type == "memory":
        hashes[m.path] = m.content_sha256
    else:  # "memory_prefix"
        print(f"{m.path}/")
```

The default `"basic"` view returns metadata only, which is all this map needs. Pass `view="full"` if you also want each memory's `content`. Memory stores are in public beta under the `agent-memory-2026-07-22` header.